**Surely Workload Identity Federation covers every way of reaching Claude, cloud-hosted endpoints included?**

It doesn't. Workload Identity Federation swaps a token from your identity provider for a short-lived Anthropic access token, and its setup steps are meant for workloads that send requests directly to the Claude API. When requests go through a cloud platform's own endpoint, you authenticate with that platform's credentials. Claude Models on Google Cloud (Anthropic managed), for instance, uses Google Cloud credentials. The deciding question is which endpoint you call. A workload that gets its identity token from Google Cloud and calls the Claude API directly can use federation, since Google Cloud is a supported identity provider.